**Which HTTP status code should I match for safety declines, 400 or 403?**

Neither. When safety classifiers decline a request to the Claude Messages API, the call comes back as a normal HTTP 200 response, and the decline is reported in the body as `stop_reason: "refusal"`. The `stop_reason` field says why Claude stopped generating, so a status-code filter or an error handler never sees a refusal. Inspect the field after the call succeeds, as in this Python SDK example:

```python
client = anthropic.Anthropic()
response = client.messages.create(
    model="claude-opus-5-6",
    max_tokens=1024,
    messages=[{"role": "user", "content": "[Unsafe request]"}],
)

if response.stop_reason == "refusal":
    print("Claude was unable to process this request")
```

If the request enables Resumable Messages (beta), follow that feature's steps for handling `refusal` instead of this sample.